**Each offering carries its own classification**

An offering, rather than the whole product, is the unit that Claude Platform classifies as promptable (open-ended instructions and output) or non-promptable (instructions, output, or both reliably limited). A product that uses Claude in more than one way therefore needs a separate classification for each offering. Take a product with a fixed recap and an open chat: the recap is non-promptable, and the chat remains promptable regardless.